**Starting the sandboxes** comes near the end of a database restore in self-hosted Claude Managed Agents, after the old server is running and the restored records have been corrected. This step can't be undone for one kind of data: every session created since the backup loses its `/workspace` files permanently. Having idle cleanup turned off does not protect those files. Save anything worth keeping beforehand, as one `.tar` file per session, and confirm with `tar -tf` that each archive lists the files you expect.